**I'm new to accessibility and have never used a screen reader. Is there a way in Claude to see how one would get through my page?**

The Accessfy Accessibility Checker – WCAG 2.2 plugin has a command for this, `/sr`. A screen reader is software that reads a page's content aloud, and `/sr` uses Accessfy to show how one moves through your page. You see the announcements it would make and the Tab order, which is the sequence in which the Tab key reaches elements. It also shows keyboard traps, spots where keyboard focus gets stuck, and unnamed fields, inputs that give the screen reader no name to announce.